Files that hold secrets, with `.env` and `credentials.json` given as examples, are ones that an automated commit in Claude Code is meant to leave out. According to the README of Anthropic's Commit Commands Plugin, the command that avoids them also writes according to conventional commit practices and adds Claude Code attribution to the message it generates. That command is `/commit`.